A bioinformatics startup exposes a sequence-alignment job through an MCP server. Jobs take several hours, so the team split the tool into "start" and "check status" and has the agent poll repeatedly.

MCP Tasks in Claude Managed Agents (beta, header `managed-agents-2026-04-01`) fit this need. An MCP server can run a call as an MCP Task, which can last longer than the usual time limit for an MCP tool. A call that becomes an MCP Task can stay open for up to 24 hours.

While the alignment runs, the agent can do other work, such as drafting the report. The script that made the call gets the result when the MCP Task ends. The session must have async tools, and the MCP server must support the MCP Tasks extension and protocol version `2026-07-28`. Jobs longer than 24 hours exceed the call's time limit.